Two costs rise as a Claude API application keeps adding tools and loads all of their definitions up front. Definitions crowd the context window, which is called context bloat, and choosing the correct tool from the long list becomes less accurate. Once the library runs to hundreds or thousands of entries, the feature to choose is one that discovers definitions and loads them only when a request needs them. On Claude 4.5 and later models, that feature is the tool search tool.